`navigate`, `screenshot`, and `left_click` are the three action members in Anthropic's example driver for Claude's browser toolset, which is in beta in the Python and TypeScript SDKs. All take a `BetaToolsetCallContext` followed by an input, and their return types differ:

- `navigate` takes `BetaBrowserNavigateInput` and returns `BetaBrowserNavigateResult`.
- `screenshot` takes `BetaBrowserScreenshotInput` and returns `BetaScreenshotResult`.
- `left_click` takes `BetaBrowserLeftClickInput` and returns nothing.

Every one of these inputs has a `tab_id`, which the driver forwards to its backend, your own browser automation wrapper.